An interface drawn on a canvas often offers no useful accessibility node for an element reference to name. Embedded video, remote-desktop surfaces, heavily virtualized lists and cross-origin iframe content often share the problem. With the Claude API's browser use tool on a supported model such as `claude-sonnet-5-5`, Claude looks at such content through `screenshot` and `zoom` and sends a pixel position, leaving your code to work out the frame under that point. The shape it sends is the `CoordinateTarget` of `browser_toolset_20260801`:

```json
{ "type": "coordinate", "x": 412, "y": 265 }
```